An online sunglasses seller wants to launch a brand-new Facebook campaign for summer from two designs in QuickDesign, and she is unsure what unit the budget number should be in. With the QuickDesign CLI, the launch is one command:

```bash
quickdesign meta publish \
  --account act_X --page 1234567890 \
  --name "Summer Sale UGC" --objective OUTCOME_SALES \
  --budget 50 --pixel 987654 \
  --design 1234 --design 5678 \
  --caption "Feel the difference" --cta SHOP_NOW --url https://shop.example.com \
  --wait --human
```

She repeats `--design` once for each design, sets the call to action with `--cta` and the link with `--url`. The `--budget` value is in the major unit of the ad account's currency, so 50 means 50 whole units of that currency. To confirm which currency applies, she checks the output of `quickdesign meta accounts`. Everything this command creates starts out PAUSED on Meta until she activates the campaign in Meta Ads Manager.